**What `account_id` means for agent sessions**

*A colleague tests Claude Managed Agents from the Console, and I start sessions with my personal key. Will the legacy Usage and Cost API show any of this, and whose name lands on it?*

Both sets of sessions appear in that API's usage report. Group the report by `account_id` and each is reported under the ID of the member who started it. That field covers sessions started in the Console, like your colleague's, and sessions started with a personal key scoped to a single workspace, so check that your key has that scope. The other grouping field is `service_account_id`, which identifies an Anthropic-managed service account and covers sessions started with a workspace key or by a deployment. Managed Agents is a beta feature.